Tomasz tests a Flutter app that runs remote guitar lessons on the Zoom Video SDK. Bug reports keep saying "the call was bad" or "it just failed", and he wants the app to show something more precise: whether a lesson is being recorded, how the connection is doing, and why an action failed.

The partner-built Zoom plugin for Claude, found in `anthropics/knowledge-work-plugins` on GitHub, has a module map for the Flutter SDK with a group called "Models / enums". An enum is a fixed set of named values. According to the map, the group contains status enums for recording, live stream, network and device. It also contains error enums and failure reasons, along with session quality/statistics objects.

Tomasz points the developers to the status enums for recording and network state, to the error enums and failure reasons for failed actions, and to the quality/statistics objects for bad calls.